Nobody left documentation for the subtitle-translation pipeline at a film festival, and it only runs once a year, so there are no recent requests to inspect. The new maintainer has the repository and read access to the Google Cloud project, and needs to know which Claude offering the pipeline uses.

Two static clues answer this. First, search the code for the SDK client. A name containing `GoogleCloud`, such as `AnthropicGoogleCloud`, or `googlecloud` in Go, points to Claude Models on Google Cloud (Anthropic managed), which Anthropic operates. A name containing `Vertex`, such as `AnthropicVertex`, or `vertex` in Go, points to Google-operated Vertex AI.

Second, look at the IAM roles, the permissions granted in Google Cloud. These three belong to the Anthropic-managed offering:

```text
roles/claude.admin
roles/claude.user
roles/claude.viewer
```

Google's own roles for Vertex AI indicate Vertex AI instead.